`_bucket_context` is a Python helper in the Claude Cookbook's context engineering notebook that shows what fills an agent's context window. It walks the `messages` list and sorts content by type. String `content` counts as user/task prompts, `tool_result` blocks as tool results, `text` blocks as agent reasoning, and `tool_use` blocks as tool-call records, measured by `json.dumps` of their `input`. This excerpt shows the reasoning and tool-call branches, where `buckets` maps each label to a list of lengths:

```python
bt = block.get("type")
if bt == "text":
    buckets["Agent reasoning text"].append(len(block.get("text", "")))
elif bt == "tool_use":
    buckets["Tool-call records"].append(len(json.dumps(block.get("input", {}))))
```